**Q: I'd have guessed the playbook questions are the heart of the commercial-legal cold-start interview. Is sharing seed documents basically an optional extra?**

The skill ranks it the other way. In the commercial-legal plugin of Anthropic's claude-for-legal repository, the cold-start-interview skill says of Part 4, the seed documents, "This is the most important part." Seed documents are the team's standard templates and recent signed agreements.

Its stated reason is that the goal is to see positions "in the wild": what a team actually signs, and not just what it says its standard is. The playbook questions in Part 2 capture stated positions, while the signed agreements in Part 4 show where those positions ended up.